**Q: I run analytics, and leadership wants proof that our AI rollout is paying off. Can I just report token usage?**

Token usage alone won't make the case. Anthropic's article on Slack's human-agent teams says it tells you the lights are on, which is important to know but not sufficient, and it calls for measuring outcomes, not activity. The article compares this to a question that Slack Chief Product Officer Jaime DeLanghe has grappled with since her early days at Slack: how to measure productivity. Sending more messages, she notes, might not mean people are getting more out of Slack. "More messages can mean people can't find what they need, or can't say what they mean the first time," she says. Measuring AI's value looks quite similar, and simple metrics don't do the job.